An effort sweep runs the same workload on the Claude API at several effort levels, effort being the setting for how many tokens the model spends. The sweep belongs on an eval, a set of test tasks whose results are scored. If the comparison is about latency in seconds, the levels should be interleaved in time. Completing every run at one level and only then starting the next level is the ordering to avoid.